**One wrapper for Zoom command messaging on Linux**

Sending, receiving and tracking connection state on the Zoom Video SDK command channel are gathered into a single C++ class in the partner-built Zoom plugin, in Anthropic's knowledge-work-plugins repository. Code on the GLib main thread broadcasts with `SendToAll` or targets one participant with `SendToUser`; other threads use the thread-safe `SendToAllFromBackground`. The SDK delegate forwards events to `OnCommandReceived` and `OnConnectResult`, and `IsConnected` exposes the connection status. Incoming messages go to a callback registered through `SetMessageHandler`:

```cpp
using MessageCallback = std::function<void(IZoomVideoSDKUser*, const std::string&)>;
void SetMessageHandler(MessageCallback callback) { m_callback = callback; }
```

The Linux example names this class `CommandHandler`.